The on-call engineer at a media group is paged because a role-sync job returns HTTP status 400. The log shows `parent_organization_required` under `error.details.error_code`, and he has not met that code before.

It comes from List RBAC Roles in the Claude API (`GET /v1/organizations/rbac_roles`), part of the RBAC Roles API that is available to Claude Enterprise organizations only. The code `parent_organization_required` means that the endpoint serves only organizations that belong to a parent organization, and the calling organization belongs to none.

The problem is thus the organization's standing rather than the syntax of the request. He checks which organization the job's credentials belong to. He also keeps this case separate from `organization_type_not_supported`, which shares status 400 but means that the endpoint does not support the organization's type.